**A container that stops when code needs a tool**

Inside the Claude API's code execution container, a script written by Claude reaches a line that calls a weather tool. The container halts while that call is carried out, and the answer is delivered to the script that asked for it, which then proceeds to its next statement. The same thing happens for every later tool invocation in the script. This execution model is how programmatic tool calling works.